**Claude for Excel and Claude for PowerPoint**, two of Claude's Microsoft 365 add-ins, can load a template that was built into a skill. A skill gives Claude specialized knowledge and workflows, and those enabled in your Claude settings are available in the add-ins. If such a skill was built with a specific Excel or PowerPoint template, the add-in can load that template exactly into the file you currently have open.